**Briefing: the CMO Studio plugin**

CMO Studio is a plugin in the Claude marketplace whose purpose is to put apps online. Its listing says that it can be used from Claude Code, from Cursor or from any AI agent, so it is not presented as tied to one coding tool.

*Services.* The listing names four services and says that they are available in one place:

- hosting
- Postgres databases
- file storage
- transactional email

*Hosting types.* Four kinds of project are named as supported by the hosting: Node.js, Python, .NET and static.

*Division of work.* CMO Studio's listing describes the roles of the agent and the person in a single sentence: "The agent does the work over MCP, you approve the deletes." MCP is the Model Context Protocol, which AI agents use to reach outside tools and services. Under this arrangement the agent carries out the tasks, and deletions are the actions for which the listing says the user gives approval.

*Contents.* Two items are included in the plugin, and their names differ only in styling. The first is a connector written as Cmo Studio, which connects to studio.cmopartners.co. The second is a component written as cmo-studio, in lowercase with a hyphen. The marketplace page for the plugin carries an "Add to Claude" link.